**Q: I'm new to hybrid RAG. I assumed the Retriever was a third search engine with its own index. Is that right?**

No, the `Retriever` is a coordinator that sits in front of the indexes. In the multi-index RAG pipeline taught in Claude Academy's course on Claude with Google Cloud's Vertex AI, the searching is done by indexes such as `VectorIndex` (semantic search over vector embeddings) and `BM25Index` (lexical keyword search). The `Retriever` class does three things when a question comes in. It forwards the user's query to each index, it collects the results that each one returns, and it merges them into a single ranked list. Your application asks the `Retriever` once and gets one ordered set of text chunks back instead of two separate lists.